`stop_sequence` and `stop_details` are companion fields to `stop_reason` in a Claude Messages API response. When `stop_reason` is `"stop_sequence"`, Claude emitted one of the strings in the request's `stop_sequences`, and the `stop_sequence` field shows which one fired. When `stop_reason` is `"refusal"`, Claude declined to respond; read `stop_details`, then retry on a fallback model. A request with Resumable Messages (beta) enabled handles `refusal` by that feature's steps. In an example `end_turn` response, both fields are empty:

```json
{
  "stop_reason": "end_turn",
  "stop_sequence": null,
  "stop_details": null
}
```